**Which prefix fits a client set to `ap-southeast-2` or `us-west-2`?**

An application whose Bedrock client points at `ap-southeast-2` and wants regional (CRIS) routing for Claude needs a model ID whose prefix covers that region, and `au.` does. The same application pointed at `us-west-2` pairs with `us.` instead. On the `bedrock-runtime` endpoint, the receiving AWS region and the regional prefix at the front of the model ID have to agree. The prefix also has to be one that the chosen Claude model takes.